Nobody gets organization-administration rights on the Claude API merely by logging in through the `ant` CLI. Privileged OAuth scopes such as `org:admin` sit outside the default set that `ant auth login` asks for, so a token has them only after an explicit request. When it is unclear whether the token in use includes such a scope, the command that reports what the active token carries is `ant auth status`.